Sessions in Claude Managed Agents (beta) are stateful resources, and their transcripts persist until you delete them. The feature is not eligible for zero data retention, abbreviated ZDR. One exception applies: self-hosted Managed Agents under Legacy ZDR. Outside that case, a developer should treat Claude Managed Agents as falling outside ZDR.